**Any naming rules for the release URL of an MCPB package? My repo name doesn't mention MCP anywhere.**

There is one rule: the package URL, which is the `identifier` in `server.json`, must contain the string "mcp" for MCP Registry verification. It can appear as part of the `.mcpb` file extension or in the name of the repository.

A repository name without "mcp" is therefore fine as long as the artifact in the URL ends in `.mcpb`. This example happens to satisfy the rule both ways:

`https://github.com/username/image-processor-mcp/releases/download/v1.0.0/image-processor.mcpb`

MCPB artifacts are currently supported when hosted on GitHub or GitLab releases, and the MCP Registry itself is in preview.